# Walkthrough: one Docker Compose host, from 0.16.0 to 0.20.0

An engineer maintains self-hosted Claude Managed Agents on a single Docker Compose host. These are her preparation notes, in the order she worked through them.

**Keys and roles.** The server API key was still the sample, `<pick-a-strong-server-api-key>`, and `default_role` gave everyone `admin`. Coming from 0.17.0 or earlier, 0.20.0 starts with neither. She replaced the publicly known key, granted `admin` to one named group, and told the other users that a lower role shows them only what they created.

**Short hostnames.** Two outside hosts had dotless names, meaning names with no domain part. A vault credential used `proxy`. That name stops resolving after the upgrade, but tokens and credentials depend on it, so she kept it. In `docker-compose.yml` she mapped it to its address under `extra_hosts` for `cma-server` and again for `cma-egress`. A name in an `issuer_url` or in a URL that an existing session uses needs the same treatment. The second name appeared in none of those places, so she swapped in its fully qualified name.

**Database path.** The team ran a connection pooler and had written its own connection strings. She checked them for forms that stop the migration or the server, a step for upgrades from 0.17.0 or earlier.

**Proxy.** Starting from 0.16.0, she also followed the steps for proxies, firewalls with path rules, and model gateways before touching the proxy or upgrading. Skipping them can make requests fail and sessions lose files.

**Disk.** In releases after 0.16.0, each session's `/workspace` usually stays for 7 idle days. The disk was small, so she shortened the period in `.env`:

```
CMA_SANDBOX_WORKSPACE_KEEP=3d
```